**`needs additional permissions` for an MCP server in Claude Code**

```text
MCP server "<name>" needs additional permissions (scope: "<scope>") — run /mcp to re-authenticate
```

Claude Code shows this when an MCP server refuses a tool call with HTTP 403 `insufficient_scope`, which is the server's way of asking you to authorize a scope. The message names that scope, and sometimes it is one your token already lists. Run `/mcp`, select the server, and authenticate again from its menu.